How many slide decks per minute can a presentation builder produce at its higher-priced speed? The developer has been guessing at a single ceiling by pushing traffic to Claude Opus 5.5 with `speed: "fast"` until `429` errors appear.

Guessing is unnecessary, because fast mode responses report the ceilings. Fast mode has a dedicated rate limit, separate from standard rate limits, and its maximums are token counts per minute. Input and output each have their own header:

| Response header | Meaning |
| --- | --- |
| `anthropic-fast-input-tokens-limit` | Maximum fast mode input tokens per minute |
| `anthropic-fast-output-tokens-limit` | Maximum fast mode output tokens per minute |

To estimate throughput, the developer divides each maximum by the typical input or output tokens of one deck and plans around the smaller result. Separately, fast mode's ramp limits can return a `429` after a sharp increase in usage. On Claude Models on Google Cloud (Google managed), Google Cloud manages rate limits and quotas.